A postdoctoral researcher drafting her first drug trial wants reviewers to grasp the whole design before they reach the dense detail. She wonders whether a picture belongs in the protocol and how large it may be.

The NIH/FDA clinical trial protocol template answers this in Section 1.2, Schema. The template is stored as `FDA-Clinical-Protocol-Template.md`, an asset of the clinical-trial-protocol skill in Anthropic's `anthropics/healthcare` GitHub repository. It is a suggested format for Phase 2 and 3 NIH-funded trials conducted under an FDA Investigational New Drug (IND) or Investigational Device Exemption (IDE) application.

Section 1.2 should include a diagram that provides a quick "snapshot" of the study, and it should ideally be limited to 1 page. Its purpose is to convey an overview of the study design, so she keeps the drawing at that level and leaves visit-by-visit procedures to Section 1.3, Schedule of Activities.